A site reliability engineer has a Claude Code command that clears cached data, and a colleague once ran it by accident. She wants it to stop and check before removing anything.

The "Simple Yes/No Decision" pattern (Pattern 1) in the interactive-commands reference of the plugin-dev plugin's command-development skill (anthropics/claude-plugins-official) handles this. The command calls AskUserQuestion, the tool for prompting the user with options, with a question that states what will be deleted. The example's frontmatter has `allowed-tools: AskUserQuestion, Bash`, and its body spells out both branches:

```markdown
Question: "This will delete all cached data. Are you sure?"
Header: "Confirm"
Options:
  - Yes (Proceed with deletion)
  - No (Cancel operation)

If user selects "Yes":
  Execute deletion
  Report completion

If user selects "No":
  Cancel operation
  Exit without changes
```

Someone who launches the command by mistake can choose "No" and leave the data as it was.